Trellis, a plugin for Claude aimed at trial court litigators, enables four kinds of work according to its Claude marketplace listing. These are legal research, analytics on judges and opposing counsel, vetting of expert witnesses, and motion drafting "grounded in real precedent". The listing presents these uses as a result of Claude's direct access to the plugin's U.S. state trial court dataset.